A freelance web developer keeps a dozen client projects side by side in one folder on her laptop. She uses Claude Code on one of them at a time and wants its file edits to land only in the project she has open, never in a neighbouring client's files.

Claude Code has a setting for this, `permissions.blockWritesOutsideWorkingDirectories`. Once it is set, three file tools, Write, Edit, and NotebookEdit, refuse any path outside the working directories, which keeps those three tools inside the project.

The setting has limits that matter for her goal. Shell commands, MCP tools, and hooks aren't covered by it, so it does nothing about what they write. To limit where shell commands write, Anthropic's changelog points to sandboxing. She also needs Claude Code 2.1.314 or later.